**Uploaded a chart, a PDF and a dataset. Now what goes in the request?**

*First week with Claude! I have three `file_id` values from the Files API and no idea where they belong.*

In a Messages API request, each `file_id` sits inside a content block, and three block types accept one: `document`, `image` and `container_upload`. Choose the block that matches the kind of file. The API checks this, and a mismatch returns a 400 invalid file type error. Putting your chart image in a `document` block is a typical way to trigger it.

The Files API itself is available on every Claude model. A particular reference works on models that support that file type. Images are supported on all current Claude models, while for PDFs and for code execution tool inputs you should check model support for those features.